A solo developer sells a screenwriting app for iPad and Mac. It calls Claude using App Attest, and he wants to move the plot-revision feature to Claude Opus 5.6 in the next release.

That became possible on January 5, 2027, when iOS and macOS apps that use App Attest gained the ability to call Claude Opus 5.6 and Claude Fable models. A condition comes with them: these models require 30-day data retention. The release note advised any developer whose app uses one of them to check the app's App Store privacy details. Before submitting the update, he should reread those details against the 30-day retention requirement, and the same review applies if he picks a Claude Fable model over Claude Opus 5.6.